**Replaying a message thread**

A replay rebuilds a message thread (beta) after the Claude Messages API answers a continue request with a 404 and `thread_not_found`. Take the full conversation from the application's own copy and send it in a new create request, with `system` and `tools` included and this field:

```json
"thread": {"type": "create"}
```

Later turns then continue from the `id` of that new response.